**"Google Cloud means base64 only", right?**

*That's what our team wiki says about sending images to Claude. I'd like to confirm before I repeat it to a client.*

The wiki is too broad, because Claude has two Google Cloud offerings and the restriction is stated for just one of them.

Claude Models on Google Cloud (Google managed) supports vision as stable, with two caveats. It accepts only base64 image sources, meaning images encoded into the request body, so URL and Files API `file_id` sources are out. Its request size limit is also lower than the Claude API's.

Claude Models on Google Cloud (Anthropic managed) is listed as stable for vision and carries neither caveat.

Ask the client which of the two they use, then update the wiki entry to name the Google managed offering specifically.